A maintainer auditing an old Claude API project may ask which models were covered when Anthropic announced deprecations on January 21, 2025. The announcement applied to three of them. If the project calls Claude 2, Claude 2.1 or Claude Sonnet 3, it depends on a model from that list.